Whether a Python loop over the Claude Messages API returns normally or raises, its background (async) tool calls still have to be closed. The closing routine works in order: it takes the finished but unsent results into `unsent` with `take_finished(0)`, adds a failed result for every call still running, and then runs these lines to clear its tracking state, stop the work and store the results in the history:

```python
running.clear()
packages.clear()
stop.set()
executor.shutdown(wait=False, cancel_futures=True)
if unsent:
    add_results(unsent)
```

Anthropic's tutorial names the routine `end_running_calls()` and places it in a `finally` block so that it always runs:

```python
try:
    run_loop()
finally:
    end_running_calls()
```